**Is there an official Claude Code plugin for competition math?**

Yes. It is called math-olympiad, and it is part of Anthropic's `claude-plugins-official` marketplace for Claude Code. Its files live in the folder `plugins/math-olympiad` of the GitHub repository anthropics/claude-plugins-official, where the `/plugins` directory holds plugins that Anthropic develops and maintains itself. The plugin's README describes it in one line: "Competition math solver with adversarial verification." In practice, it works on contest problems such as IMO (International Mathematical Olympiad) and Putnam questions and then has a verifier attack the resulting proof with targeted checks before a finished version is produced.